`ClaudeAgentOptions` and `ClaudeSDKClient` are the two Python classes that the Claude Cookbook tutorial "The chief of staff agent" (September 12, 2025) imports from the Claude Agent SDK. The first holds an agent's configuration and the second runs the agent. Right after the import, the notebook defines a `MODEL` constant used throughout, set to Opus 5.5, which it chose for superior planning and reasoning capabilities.

```python
from claude_agent_sdk import ClaudeAgentOptions, ClaudeSDKClient

MODEL = "claude-opus-5-5"
```